Who owns which condition on a conditionally allowed AI use case is illustrated by these example pairings:

- GC: legal sign-off
- Procurement: specific vendor only, naming the approved vendor
- Product / Legal: disclosure to affected parties
- Product: human in the loop, with no automated decisions
- Privacy counsel: privacy review / PIA
- AI governance counsel: AI impact assessment

Each requirement is marked "e.g." as an illustration, and each row has a Done? checkbox. The rows come from the template conditions table in the use-case-triage skill of the ai-governance-legal plugin, repository anthropics/claude-for-legal.